A market analyst has fifteen competitor pricing pages to review, and he suspects one or two of the links are dead. He doesn't want to fetch them one by one, and he doesn't want a single broken address to sink the whole job. The Lyrenth plugin in the Claude marketplace, which converts public URLs into clean Markdown, has a tool for each case. `read_url` handles one page. `read_urls` takes up to 20 URLs in a single call, so all fifteen fit in one batch. It also has per-URL error isolation, meaning a failure on one address does not block the others. A dead link fails on its own while the remaining pages are still read. A list longer than 20 exceeds the limit for one call and has to be split.